A brewery's developer has created a new signing authority and a server certificate for the connection that lets Claude read fermentation tank logs. Her plan is to deploy the certificate now and sort out the admin side next week.

That order breaks the connection. On an MCP tunnel in Claude Enterprise that uses your own certificates, the certificate authority (CA) must be added to the tunnel before any certificate from it is deployed, because requests fail unless that CA is active on the tunnel.

Adding the CA takes three things: OpenSSL 3, an Owner who adds the file in claude.ai, and `ca.crt` from a CA that is dedicated to the tunnel and meets the CA certificate requirements. A CA that the brewery also uses for other servers doesn't qualify, since it must be dedicated to the tunnel.